A technical trainer has just edited a settings file to add a secret, and wants to confirm that the value was saved without having it printed to the terminal. She is setting up an Anthropic MCP tunnel.

The `/create-docker-mcp-tunnel` command in the mcp-tunnels plugin checks the tunnel token without displaying it. It runs a quiet `grep` in the deployment directory (`$DIR`) for a line in `.env` that starts with `TUNNEL_TOKEN=eyJ`:

```bash
cd "$DIR" && grep -q '^TUNNEL_TOKEN=eyJ' .env && echo "token looks set" || echo "token NOT set — edit .env"
```

If the placeholder is still there, she sees the second message and edits the file. The command then loads the `.env` values into the shell for the OpenSSL and configuration steps, echoing only the domain:

```bash
cd "$DIR" && set -a && . ./.env && set +a && echo "domain: $TUNNEL_DOMAIN"
```